To give Claude its task instructions before a customer types anything, the Python customer support example opens the conversation with a prepared exchange. The instructions go in as a user message, followed by a one-word assistant acknowledgment. A membership check makes this happen on first load only. The exchange lives in Streamlit's `st.session_state`, which is handed to the `ChatBot` constructor so the SDK wrapper class works from the same history:

```python
import streamlit as st
from chatbot import ChatBot
from config import TASK_SPECIFIC_INSTRUCTIONS

if "messages" not in st.session_state:
    st.session_state.messages = [
        {"role": "user", "content": TASK_SPECIFIC_INSTRUCTIONS},
        {"role": "assistant", "content": "Understood"},
    ]

chatbot = ChatBot(st.session_state)
```